**Highlighting while reading**

Some people select text as they read, and Kwame, a data analyst reviewing long SQL files, is one of them. Whatever he has highlighted shows up in the prompt box and joins his next message to Claude, even when it is unrelated. He has taken to clicking on an empty spot before typing.

This behavior comes from `claudeCode.attachSelection` in the Claude Code VS Code extension. With its default of `true`, the text you select in the editor is added to your messages and displayed in the prompt box. The setting is available from extension v2.1.300.

Kwame searches VS Code's settings for `claudeCode.attachSelection` and turns it off. When he does want Claude to look at a particular block of a query, he can still add that selection deliberately as an @-mention.